At most 255 wrapped MCP tools fit on a Claude Managed Agents (beta) agent that also declares the built-in toolset and nothing else. Wrapping a server means declaring its tools individually as custom tools, so each one is counted separately, while the whole built-in toolset counts once. The total is measured against the limit of 256 entries in the agent's `tools` array.